**"Write the design doc or RFC" (Claude Academy use case)**

"Write the design doc or RFC" is an engineering use case on Claude Academy. It runs in Claude Cowork and is listed at about 10 minutes. The output is a structured proposal, the kind of written engineering plan that teams call a design doc or RFC, with two parts already filled in: prior art, meaning what has been tried before, and the trade-offs between possible approaches.